# Code review: OpenTelemetry settings in a TypeScript Claude Agent SDK script

The submitted change tries to turn on OpenTelemetry metrics for an agent:

```typescript
import { query } from "@anthropic-ai/claude-agent-sdk";

for await (const message of query({
  prompt: "List the files in this directory",
  options: {
    env: {
      CLAUDE_CODE_ENABLE_TELEMETRY: "1",
      OTEL_METRICS_EXPORTER: "console",
    },
  },
})) {
  console.log(message);
}
```

**Blocking: the inherited environment is lost.** The Agent SDK runs the Claude Code CLI as a child process, and in TypeScript `options.env` replaces that process's inherited environment entirely. This two-key object drops `PATH`, `ANTHROPIC_API_KEY` and every other variable. Spread `process.env` first. The Python SDK merges `ClaudeAgentOptions.env` on top of the inherited environment, so the spread is a TypeScript requirement.

**Blocking: `console` is not a safe exporter here.** That exporter writes telemetry to standard output, which the SDK uses as its message channel. The value should be `otlp`, which selects the OpenTelemetry Protocol. For local inspection, run a local OpenTelemetry Collector and point `OTEL_EXPORTER_OTLP_ENDPOINT` at it.

The corrected version:

```typescript
import { query } from "@anthropic-ai/claude-agent-sdk";

const otelEnv = {
  CLAUDE_CODE_ENABLE_TELEMETRY: "1",
  OTEL_METRICS_EXPORTER: "otlp",
  OTEL_EXPORTER_OTLP_PROTOCOL: "http/protobuf",
  OTEL_EXPORTER_OTLP_ENDPOINT: "https://collector.example.com:4318",
  OTEL_EXPORTER_OTLP_HEADERS: "Authorization=Bearer your-token",
};

for await (const message of query({
  prompt: "List the files in this directory",
  options: { env: { ...process.env, ...otelEnv } },
})) {
  console.log(message);
}
```

**Suggestion: consider removing `options.env` altogether.** Per-call variables are meant for cases where different agents in one process need different telemetry settings, and this script has a single agent. Setting the same variables in a Dockerfile, Kubernetes manifest, orchestrator or shell profile before the application starts is the recommended production approach. The child process inherits them by default, so each `query()` call would pick them up with no telemetry code in this file.